The sign-in button and the Linked billing button make up the set of Claude buttons available in Claude Platform OAuth, which is in beta and might not be suitable for production use. A developer adds the first to an application for signing in with Claude, and the second for Linked billing. Their design is identical. What separates them in Anthropic's samples is the wording on the button and the back-end route that each one links to.